Claude Code usage is not reported under a claude.ai Project unless something names one. An organization can supply a default through `attributionProjectPolicy`. A Project can also be named with a string in a user, project, local or managed settings file, under the key `attributionProject`, which starts out unset. That string is a Project UUID or a Project ID, or, on a Claude apps gateway, a billing group.